Financial reasoning, multitasking, and staying focused through longer multi-step tasks were the three strengths Anthropic singled out when it described its model for finance work on February 5, 2026. In each of these areas, the company claimed, Claude Opus 4.6 was substantially better than other models then in the market. The claim is Anthropic's own and appeared in its article titled "Advancing finance with Claude Opus 4.6."